**Looking back over a session before resuming it**

Before sending a new message to an idle Claude Managed Agents (beta) session, an application may want to see every event so far. An event stream cannot supply this, since it delivers only what is emitted after it opens. The full history comes from a list call, shown here in Python with the results gathered into pairs:

```python
history = client.beta.sessions.events.list(session.id)
timeline = [(event.type, event.processed_at) for event in history.data]
```

Leaving out any filter is what makes `client.beta.sessions.events.list` return the whole history in `data`.